**Q: There are so many prompting tricks out there. How do I decide which ones a given prompt needs?**

Anthropic's guide "Best practices for prompt engineering for 2026," dated November 10, 2025, suggests five questions:

1. Is the request clear and explicit? If not, fix clarity first.
2. Is the task simple? Use only the core techniques: be specific, be clear and provide context.
3. Does it require specific formatting? Use examples or prefilling, which controls how the response starts.
4. Is it complex? Consider prompt chaining, which splits the work into sequential prompts.
5. Does it need reasoning? Use extended thinking (Claude's feature that automates structured reasoning) if it is available, or chain of thought, meaning instructions such as "Think step-by-step."